**The agent toolset's byte constant after upgrading to v1**

When code that imports a max-bytes constant from the agent toolset module stops working after an upgrade of the Anthropic Python SDK from `0.x` to version 1, check the constant's name. Version 1 provides `anthropic.lib.tools.agent_toolset.DEFAULT_MAX_FILE_BYTES`. The earlier `anthropic.lib.tools.agent_toolset.READ_MAX_BYTES` is no longer exported, and each reference to it should be pointed at the new constant.

```python
from anthropic.lib.tools.agent_toolset import DEFAULT_MAX_FILE_BYTES
```